After every sales call, Rosa types a note into her company's CRM. She wants an agent to prepare those notes, plus follow-up proposals that she insists on reading before any prospect sees them.

The interview guide in the launch-your-agent skill gives each request its own mapping on Claude Managed Agents. A draft inside another system, such as a pull request, ticket, email draft or CRM note, has two routes. One is an MCP write tool, a connector tool that writes into that system, gated `always_ask` in v0, the first version. That permission policy makes the agent ask before acting. The other route is draft-text-only output, with no writing into the CRM at all.

The proposals fall under a separate row: anything a human must review before it goes anywhere. For those, the agent stays draft-only, and the review step lives in Rosa's own interface.